The provider of a Claude app is the service through which it calls Claude: the first-party Anthropic API, Claude Platform on AWS, Amazon Bedrock, Vertex AI, or Foundry. It determines how eval code is written. Everything in the eval runner, the script that runs the app over test inputs, must use the same provider's client class and model-ID format as the app under test. Judge calls, where a model grades outputs, fall under the same requirement.